**`budget` on a Managed Agents session with async tools**

The `budget` of a Claude Managed Agents session has to be set at creation; a session created without one can't be given one later. Its amount is expressed in cents, so "500" means $5. With async tools on, reaching the budget prevents new calls from running, but it doesn't halt everything. Open scripts and the calls they already have open can continue, and a waiting call that you allow still runs. The session's list cost can therefore end up above the cap.